`client.messages.create(...)` and `client.beta.sessions.*` are called the same way on an SDK client for Claude Models on Google Cloud (Anthropic managed) as on the standard `Anthropic()` client. The Google Cloud clients, which are in beta, differ in how they are installed and constructed, not in how they are called afterwards. A matching method name doesn't guarantee that a feature is available, since the platform has per-feature limits. The `ant` CLI skips the construction step entirely, because it has no client to build.